Step 3 of the `rfq-to-quote` skill in Claude for Manufacturing checks the RFQ (request for quote) against the plant's constraints. A hard disqualifier stops the sequence there with a no-bid recommendation and its specific reason, before the customer is asked anything. Two limits apply. The stop ends the sequence but not the inquiry: the estimator can override and proceed, and the inquiry stays open. And only violations determinable from stated facts qualify; anything resting on a missing field becomes a scoring input for step 5.